**Q: I set one connector tool to "Always ask" in Claude and assumed that protected the data behind it. Claude pulled up the same information with no prompt. Is that a bug?**

It can happen by design. "Always ask," the permission that has Claude request your approval before each use of a connector tool, is attached to the single tool you selected and not to the information that tool reaches. Claude may be able to get the same content through a different tool, whether in that connector or a separate one, without asking you.

To close the gap, look for every other tool that can reach that information and set those to "Always ask" as well, where the option exists. The setting is rolling out gradually on Pro, Max, Ultra, Team, and Enterprise plans.